Finding out which advisor model the primary thread of a Claude Managed Agents session can consult takes one string in Terraform: the advisor model id. The Anthropic Terraform provider, currently in public beta, returns that id in a read-only attribute called `model`. No other attribute appears beside it in its block, which is `multiagent.multiagent_20261001.advisor.enabled` in the `anthropic_beta_agent` data source.